The gotchas file in the build-agent skill of Anthropic's Small Business plugin warns against generic business language. A skill written in vocabulary the owner doesn't use feels like it belongs to someone else, and the owner won't trust it to run unattended, which was the whole point of building it. The bad example is "Reconcile revenue recognition variances against booked commitments." The good example uses plain wording about matching the carrier file against what's booked and flagging anything off by more than USD 5.